A custom tool call in Claude Managed Agents passes through three steps, and the developer's application is responsible for two of them. First, the agent emits an `agent.custom_tool_use` event. Second, the application reads the `evaluated_permission` on that event. Third, provided the call is allowed, the application executes the tool and sends back a `user.custom_tool_result` event carrying the outcome. The permission check comes before execution.